Dario is a freelance developer who manages cloud apps for three clients, each in a separate organization. He wants Claude's help with one client's project only. That project also needs a database password, and he wonders whether he has to paste it into the conversation.

The Control Plane plugin's listing on the Claude marketplace answers both questions. The connector acts only on the organizations that the user grants when connecting, so Dario grants that one client's organization and the other two stay outside its reach. Secret values, according to the listing, come from one of two places: Control Plane generates them, or the user enters them in the Control Plane Console. They are never entered in the chat. Dario can have the password generated or type it into the Console himself.